A project manager at a drug developer described the compound in a chat last week. That conversation is gone, and he wonders whether the later stages of the study plan can still be written.

The clinical-trial-protocol skill in Anthropic's anthropics/healthcare GitHub repository is designed for this through step independence. Its workflow is divided into subskills, one instruction file per step, and their output is saved in waypoint files in the `waypoints/` directory. Each subskill is designed to:

- read only from waypoint files, not from conversation history
- produce complete output in a single execution
- not depend on conversation context from previous steps
- be runnable standalone

What matters for the manager is therefore the saved files, such as `waypoints/intervention_metadata.json`, which holds the intervention information and status. With those in place, he can restart the skill and continue from the next incomplete step.